**Q: Checking before I touch my build settings: the Zoom Video SDK for Linux needs C++17, correct? I'm looking at "ISO C++17 does not allow dynamic exception specifications".**

Correct. The Zoom plugin, a partner-built Claude plugin in Anthropic's knowledge-work-plugins repository, states in its Video SDK for Linux build-errors guide that the SDK requires C++17. It lists "ISO C++17 does not allow dynamic exception specifications" under compiler errors, and its solution is to set the language standard in CMake. One line selects C++17 and the other marks that standard as required:

```cmake
set(CMAKE_CXX_STANDARD 17)
set(CMAKE_CXX_STANDARD_REQUIRED ON)
```